Two engineers at a dog-walking marketplace paired on an Admin API task, each logged in to an `ant` CLI profile named `admin` with the `org:admin` scope. One has an everyday profile to return to. The other installed `ant` this morning and has only `admin`.

Both start with `unset ANTHROPIC_AUTH_TOKEN`. The first engineer then runs `ant profile activate` with the profile that `ant profile list` marked `*` before the login. If none was marked, or `admin` was, any other profile serves.

The second engineer has no other profile, so the way out is:

```bash
env -u ANTHROPIC_BASE_URL ant auth logout --all
```

This removes every profile and credential, so it suits only the case where no other profile exists. Finally, anyone who unset `ANTHROPIC_BASE_URL` for the session sets it again or closes the shell, since until then its calls skip that proxy or gateway.